# How to Support Faculty After an AI Rollout: Syracuse University's Steps

Once everyone at Syracuse University had a Claude license, the question became how to make sure it was used well. Anthropic's case study describes what the university did, and another institution could follow the same steps.

**1. Test in a real course and ask teaching experts about weak results.** Chief Digital Officer Jeff Rubin started in his own classroom with a multiple-choice practice exam. The students who used it did only marginally better than average. Experts from the School of Education explained that the format did not test recall, because students clicked through answers without engaging with the material, and Rubin then redesigned the assessment.

**2. Offer voluntary training.** Syracuse's AI workshops are voluntary, and each session regularly attracts 200 to 500 participants.

**3. Give concerns a forum.** The university set up Communities of Practice, open forums in which faculty and staff talk through worries that range from academic integrity to mental health. One faculty member who had first described AI as "ruining education" later wrote to say she was excited about the future. In Rubin's view, people are so focused on students that they overlook faculty: "we've got to educate the educators."

**4. Track use across groups.** The case study reports an 80-90% weekly active usage rate among licensed users, with file uploads in the majority of conversations rather than text-only prompts. From October through April, student peak daily active users rose 394% and staff 214%. Leadership took part as well, with 123 of 139 university leadership team members actively using Claude.